When a member with the "Custom" role needs to check the default model, model access, group definitions, or role definitions in a Claude Enterprise organization, the pages involved are Models, Groups, and Roles in organization settings. All three appear once a custom role assigned to the member's group grants Identity & Access. The View level is enough to open them read-only. The Manage level opens them too, but it lets holders expand their own access, so only trusted security and IT administrators should have it.